Anthropic's `customer-bucket-setup.yaml` is a CloudFormation template for customer-managed Enterprise Frontier Safeguards (EFS) storage. A single stack made from it creates one Amazon S3 bucket for retained data, transcripts and review files, the KMS key that encrypts the bucket, and seven roles that Anthropic assumes. Deploy only the file that the Claude Console gives you, and deploy it unmodified. The copy printed in Anthropic's documentation is for reading: it shows `o-xxxxxxxxxx` in place of Anthropic's AWS organization ID.